How tightly should instructions constrain Claude? The answer comes from asking how easily the task goes wrong and how much it changes between cases. An operation that is fragile and prone to errors needs the tightest instructions. One with a favored pattern that tolerates a little deviation needs a middle level, and one with several valid approaches can be left loose. Agent Skill authoring calls these three settings low, medium and high degrees of freedom, in that order.